# Drafting a how-to article the /kb-article way

In Anthropic's customer-support plugin, part of the knowledge-work-plugins repository, the `/kb-article` skill defines a how-to article as step-by-step instructions for accomplishing a task. The procedure below follows its template and recommendations.

**1. Lay out the structure.** The template reads:

```
# How to [accomplish task]

[Overview — what this guide covers and when you'd use it]

## Prerequisites
- [What's needed before starting]

## Steps
### 1. [Action]
[Instruction with specific details]

### 2. [Action]
[Instruction]

## Verify It Worked
[How to confirm success]

## Common Issues
- [Issue]: [Fix]

## Related Articles
- [Links]
```

**2. Open with the task in plain language.** The formula for a how-to is "This guide shows you how to [accomplish X]." It differs from the troubleshooting opening, "If you're seeing [symptom], this article explains how to fix it.", which starts from something the customer observes.

**3. Begin every step with a verb.** Where a step involves navigation, give the specific path, as in "Go to Settings > Integrations > API Keys".

**4. Describe the result of each step.** Tell the reader what should appear, for example "You should see a green confirmation banner".

**5. Check the instructions.** Test the steps yourself, or verify them against a recent ticket resolution.

**6. Get a review before publishing.** The skill's maintenance schedule requires peer review of each new article, and technical content also goes to an SME (subject matter expert). The same schedule, given because knowledge bases decay without maintenance, sets recurring work after publication, including weekly status updates on all open known issues.